Machine code gave way to assembly, assembly to C, and C to modern high-level languages, with every new abstraction layer narrowing the distance between what a person thinks and what a machine executes. The latest step in the sequence is conversation between humans and machines. This account comes from Anthropic, whose 2026 Agentic Coding Trends Report ranks the present shift in human interaction with computers among the most significant since the graphical user interface.